Adding a plugin entry that is something other than a plugin ID makes a Claude Tag Bundle request invalid. So does an unrecognized field in a plugins request, or a repository entry that matches no accepted form. The Claude Tag API, a beta for Claude Enterprise organizations, rejects such input with `400` and no error code. It responds the same way to an operation that doesn't apply to the given organization, Bundle, workspace, or channel. The error message names the thing to fix.